**Who resends a structured outputs request after a schema mismatch**

Retrying after Claude's output misses its JSON schema is your application's job, because the Claude SDK makes no new attempt in this case. Your code has to detect the failure, drop the response, and issue the request again. On models later than Claude 5.5, the stop reason to detect on the Claude API is `schema_enforcement_failed`.